Code Review and PR Steward, two of the three parts of Anthropic's Claude Ship, are turned on by an admin. The admin does this repository by repository, in organization settings. PR Steward is the agent that works on failing checks, merge conflicts and review feedback. Claude Ship was announced in beta on November 23, 2026 for GitHub repositories on Team and Enterprise plans.